**Q: New here! Can Claude Duet grab a spreadsheet off my laptop, edit something I made in Claude, and pull up Personal Finance?**

Not during the research preview. Files stored on your computer aren't visible to Claude Duet, and it can't see all of your projects either. Work you've done in Claude is read-only for it: Claude Duet can read that work, but it has no way to change it. Personal Finance isn't offered in Claude Duet at all. One more thing to expect as you get started is that certain connectors, Slack being one example, work with limits when used in Claude Duet.